`AUTOFIX_MAX_USD` and `AUTOFIX_MAX_ACTIVE` are the two limits on cost in the Sentry autofix quickstart (`managed-agents/sentry-autofix`). `AUTOFIX_MAX_USD` sets a hard spend cap for each Claude Managed Agents session, with a default of $10 at list prices, and a session pauses when it reaches the cap. `AUTOFIX_MAX_ACTIVE`, which defaults to 3, limits how many fixes run at once. During a burst of new issues, the extra ones are logged and skipped instead of multiplying the per-session cap.